The procurement form at a solar-panel installer offers two similar entries for Claude on Google Cloud, and the developer has to tick one. His quoting tool makes single Messages API calls today. Next quarter it gains a site-survey agent on Managed Agents, and he wants both kinds of call visible in one observability dashboard.

OpenTelemetry tracing in the Anthropic SDK provides that view by emitting a span, one traced operation, per request. The two entries differ in what they list for it:

| Platform | Messages API | Managed Agents |
| --- | --- | --- |
| Claude Models on Google Cloud (Anthropic managed) | Available | Available |
| Claude Models on Google Cloud (Google managed) | Available | Not listed |

Every available entry covers all models. Either platform would serve the quoting calls, but only the Anthropic managed one also lists the agent's API, so he chooses Claude Models on Google Cloud (Anthropic managed).